# Worked example: pointing a Claude Code hook at a plugin's MCP server

A developer has a working MCP tool hook, a Claude Code handler that calls a tool on a configured MCP server. It runs `security_scan` on `my_server` after each Write or Edit:

```json
{
  "hooks": {
    "PostToolUse": [
      {
        "matcher": "Write|Edit",
        "hooks": [
          {
            "type": "mcp_tool",
            "server": "my_server",
            "tool": "security_scan",
            "input": { "file_path": "${tool_input.file_path}" }
          }
        ]
      }
    ]
  }
}
```

The `input` value is a template. Strings in `input` accept `${path}` substitution from the JSON input of the hook, so each call receives the path of whichever file Claude has just changed.

**Moving the server into a plugin.** Suppose the same tool now ships in a plugin called `my-plugin`, on a server with the key `db`. Writing `"server": "db"` would be wrong. A plugin-bundled server is addressed by its scoped name, which follows the pattern `plugin:<plugin-name>:<server-name>`:

```json
{
  "type": "mcp_tool",
  "server": "plugin:my-plugin:db",
  "tool": "security_scan",
  "input": { "file_path": "${tool_input.file_path}" }
}
```

**Handling a recurring size error.** After the move, the developer repeatedly sees a hook error that ends with "If this keeps happening, the tool must send a smaller answer." Claude Code could not read the tool's reply because of its size. Since the event is `PostToolUse`, the error doesn't block anything, but the scan gives no verdict either. There are two remedies. On the server, `security_scan` can be changed to return less data. In the hook, the `tool` or `input` field can be changed so that the reply comes back smaller.